**Q: We have a service account that no longer needs to be in one of our workspaces. Which Claude API call takes it out, and what credential does that call want?**

The call is Delete Service Account Workspace Member. Send a DELETE request that names both the workspace and the service account in the path:

```
DELETE /v1/organizations/workspaces/{workspace_id}/service_accounts/{service_account_id}
```

As its credential, the endpoint requires an OAuth access token with the `org:admin` scope, and it does not accept Admin API keys. There are two ways to get the token: run `ant auth login --scope org:admin`, or use a workload identity federation rule.